**Q: Unified Claude sandbox: shared across users? And does it run forever?**

Neither. In the unified Claude experience for Claude Enterprise, where Chat and Cowork are merged, the sandbox is the isolated cloud environment in which Claude runs code and works with files. It is allocated per conversation: each conversation that needs one gets its own virtual machine, and Anthropic manages that machine. Two conversations that both need a sandbox therefore get separate virtual machines. The machine doesn't stay up indefinitely, either. After a few minutes idle it stops, and its disk is saved as an encrypted snapshot.